For a quick look at how a Claude Managed Agents agent (beta) has changed over time, full records are more than necessary; each entry's `version` and `created_at` are enough. Anthropic's `ant` CLI can print exactly that pair as one JSON object per line, given an agent ID stored in the shell variable `FIRST`:

```sh
ant beta:agents:versions list --agent-id "$FIRST" --transform '{version,created_at}' --format jsonl
```

The trimming is done by `--transform`, the line layout by `--format jsonl`, and the underlying command is `ant beta:agents:versions list`.